An e-commerce search team is porting its product-description generator from Amazon Bedrock to Claude Models on Google Cloud (Google managed). On Bedrock, the code tagged each request with the merchant it served by adding a top-level `user_profile_id` field to the body, and a developer plans to copy that over.

That field holds a user profile ID, the identifier that attributes a request to an end customer, and its location depends on the platform. Claude Models on Google Cloud (Google managed) takes it in a header, not in the request body:

```
anthropic-user-profile-id: uprof_011CZkZCu8hGbp5mYRQgUmz9
```

With an SDK, the developer uses the latest version of the client for this platform, `AnthropicVertex`, and passes the ID in its user profile argument. The client then sends the header. Each Google Cloud project that sends these IDs must already be linked to the organization that creates the profiles.